**Catching the evidence: when to read each MCP tunnel log**

Some logs in a Claude Enterprise MCP tunnel stack are useful only at a certain moment or with a certain scope. The notes below assume the install name `mcp-tunnel` and, for research preview tunnels, release 3.0.0 or later.

**Tunnel client log: read from the start.** A client refused at the tunnel's limit writes `relay reports this tunnel at capacity` only in roughly the first minute of waiting, so a `--since` filter can hide it. Read without the flag. On Helm, an older line from a pod at `2/2` under `READY` can be ignored.

**Setup log: read before cleanup.** After a failed Argo CD setup sync, this command removes the setup Job together with its log:

```bash
kubectl delete job,sa,role,rolebinding,netpol -n mcp-tunnel \
  --field-selector metadata.name=mcp-tunnel-setup
```

If an object stays, remove its `argocd.argoproj.io/hook-finalizer` finalizer, for example with `kubectl edit`.

**Proxy log: read during a sign-in.** To confirm that an OAuth token exchange passes through the tunnel, look for the token request arriving and the authorization server replying.

**Renewal output: read as it runs.** On the first Docker Compose host, never an added one, a setup-issued certificate is renewed with:

```bash
docker compose run --rm -T setup renew-cert --output=dir:/data --renew-before=720h
```

Expect `certificate renewal completed successfully`, or `not yet due for renewal; skipping` with more than 30 days left.

**Failed renewals: read afterward.** On Helm, the renewal CronJob's failed Jobs have logs; check them along with the egress policy's `cert-renew` rule. On Docker Compose, check the renewal schedule.